**Where to find complete apps built on Claude Managed Agents**

A developer looking for a whole runnable application on Claude Managed Agents, rather than a notebook tutorial, needs a different Anthropic repository from the one with the cookbooks. The split is by format: notebooks stay in `managed_agents` inside anthropics/claude-cookbooks, and full apps have their own home on GitHub. That home is the `managed-agents` directory of anthropics/claude-quickstarts.